`worktree.bgIsolation` is the Claude Code setting that controls whether background sessions move into an isolated git worktree before editing files. Setting it to `"none"` turns that isolation off, which suits a repository where git worktrees are impractical. Background sessions then edit your working copy directly, with no move into a worktree first. Add it to the project's `.claude/settings.json`:

```json
{
  "worktree": {
    "bgIsolation": "none"
  }
}
```